**Q: Total beginner here. How does a language model like Claude "know" that a cat and a kitten are similar things?**

Through embeddings. A model first turns text into tokens, chunks of text with numerical IDs. It then assigns each token a score along many dimensions, and that multi-dimensional score is the embedding. A toy version with two dimensions, cute and big, could look like this:

```
"cat" = [ 8.0, 3.5 ]    cute, big
```

Those scores make the token a point in space. Tokens with similar meanings get similar scores and land near each other, so "kitten" sits close to "cat" even if their IDs are far apart in the vocabulary. Real LLM embeddings work the same way, except that they have thousands of dimensions and the dimensions aren't labeled.